Whether an MCP client and a server already know each other determines which registration mechanism suits them. Most often they have no prior relationship, and for that situation the Model Context Protocol (MCP) authorization specification (2026-07-28) points to Client ID Metadata Documents. When a relationship does exist, so that a client ID can be hardcoded in the client or entered by a user who registered an OAuth client, the matching mechanism is pre-registration.